One Claude Managed Agents session (beta) can hold threads from dynamic workflow runs alongside threads that belong to no run. To sort them, read a single field, available both on the thread and on the `session.thread_created` event that announces it. Threads sharing the same value belong to the same run. A `null` marks a thread outside any run, such as one the coordinator agent delegated to directly. That field is `workflow_run_id`.